# Retrospective: the "breakpoint on the last tool" rule in a Claude API app

**Background.** A travel-planning app built its Claude API `tools` array in code. One helper added `"cache_control": { "type": "ephemeral" }` to whichever tool came last. That property sets a prompt-cache breakpoint at the tool definition carrying it, and all tools can take it, `mcp_toolset` and the wait tool included.

**What changed.** To shrink the initial system prompt, the team marked rarely used tools with `defer_loading: true` and declared a tool search tool. A deferred tool stays out of the initial system prompt until tool search returns a `tool_reference` for it. The deferred tools were appended at the end of the array, so the helper gave the last one a breakpoint.

**Why that was wrong.** A tool with `defer_loading: true` can't also carry `cache_control`. It is one of two pairings the Claude API disallows; the other is `strict: true` on a user-defined tool whose `allowed_callers` lists a code execution caller. Apart from those two, the properties a tool supports can be combined.

**The fix.** The helper now chooses only among non-deferred tools. Deferred tools need no breakpoint to protect the cache, because tool search can load one partway through a conversation without invalidating an existing cache entry.

**A related finding.** The app also declared `computer_toolset_20260801`, a single entry that stands for a fixed set of member tools, adjusted through `configs`. For this toolset and `browser_toolset_20260801`, `cache_control` belongs on the entry and never inside member `configs`, while `defer_loading` is set per member inside `configs`, with the same value for every enabled member. The helper now skips a toolset entry whose members defer and places the breakpoint on a non-deferred tool.